**Sign-in codes when the console manages the app**

Kofi runs IT for a property management company and wants Claude to fetch the emailed login codes that leasing agents need. A friend told him to set `builtinBrowserSignInCodesEnabled`, but Kofi manages his deployment from the Enterprise Admin Console.

For Claude Desktop on third-party (3P) managed from that console, Kofi doesn't set the key. He turns on the built-in browser, and then turns on the **One-time sign-in codes** switch in the same section. On version 20.10192.0 or later, Claude can then look for a one-time code in an agent's connected apps, such as email. It offers the code on the secure sign-in form, where users supply a password or code for a site.

Kofi should know where the codes travel. Each code that Claude finds is part of the conversation, so it goes to the company's inference provider and stays in the conversation's history on the device.